Before rolling it out to the on-call rotation, site reliability engineer Hana wants to be sure about a Claude Code shortcut that runs small shell commands and feeds their output to the prompt. She needs to know it works, and also that it can't run things she didn't intend.

Slash commands run shell code with the !` syntax: an exclamation mark followed by a command in backticks. Level 6 of the testing-strategies reference, in the command-development skill of the plugin-dev plugin (anthropics/claude-plugins-official), is called Bash Execution Testing. It asks the tester to confirm four things. The !` commands execute correctly. Their output is included in the prompt. Command failures are handled. And, for security, only allowed commands run.

Hana's test plan therefore includes a working call, a failing call, and a call outside the command's `allowed-tools` frontmatter.